Exploring and understanding complex setups, and getting better access to documentation, are the uses that one Claude marketplace listing claims for its tool. The means it describes is an interface to Blender's Python API that works in natural language. The tool is Blender MCP, presented on claude.com under the plugin name Blender.